**Shutting out one tool of a connector**

A remote MCP server added to Claude as a custom connector may offer tools a person has no use for, such as one that deletes data when only reading is wanted. The chat **+** menu toggle turns off the whole connector, but control also exists per tool. In the connectors list at claude.ai/customize/connectors/yours, selecting the connector lets the user change the unneeded tool's permission, and the value to choose is **Blocked**.